Two saved request logs sit side by side on a developer's screen. She builds a meal-planning chat app on the Claude API and compares consecutive requests by eye, hunting for whatever change stops prompt caching from matching the earlier prefix (the opening part of the prompt shared between turns).

Cache diagnostics, released in beta on May 13, 2026, moved that comparison into the API. A Messages request needed two additions: the `cache-diagnosis-2026-04-07` beta header and a `diagnostics.previous_message_id` value identifying the earlier message.

```json
{
  "diagnostics": {
    "previous_message_id": "<id of the previous message>"
  }
}
```

The API then reported a `cache_miss_reason`, which explained where the prompt cache prefix diverged from the previous turn. For the meal planner, that field points to the part of the prompt that shifted between turns.